**A local marketplace and `claude plugin eval` as pre-release tests**

A local marketplace lets an author test a Claude Code plugin before releasing it. The author creates the marketplace, a JSON catalog that lists the plugin, and adds it from the shell:

```bash
claude plugin marketplace add ./path-to-marketplace
```

Next the author installs the plugin from that marketplace and starts a session to confirm that it loads. If the plugin has an eval suite, running `claude plugin eval` in the shell catches regressions when the plugin changes.